**`PermissionRequest` hooks (Claude Code)**

`PermissionRequest` hooks run when Claude Code is about to ask the user for permission. Auto-approval requires the hook command to write a JSON decision to stdout; an exit code alone is not enough. If that decision contains `"behavior": "allow"`, Claude Code answers the request on the user's behalf. One condition applies to tools that require user interaction, such as `ExitPlanMode`, which Claude calls to proceed after presenting a plan: the allow must also include `updatedInput`. Without it, Claude Code ignores the allow and still shows the prompt.